**Removing everything from the cluster, sandboxes first**

To take self-hosted Claude Managed Agents off Kubernetes, begin by halting the dispatcher with `kubectl -n cma scale deployment/cma-dispatcher --replicas=0`. Run `kubectl -n cma delete sandboxwarmpools --all` and `kubectl -n cma delete sandboxclaims --all`, plus `kubectl -n cma delete sandboxes --all` on GKE. Keep checking `kubectl -n cma get sandboxes,pods,pvc` until no sandbox, sandbox pod, or volume remains, ignoring `cma-egress` pods for now. Finish with `helm uninstall cma --namespace cma`, `helm uninstall cma-server --namespace cma-server`, and `kubectl delete namespace cma cma-server`.